**Zoho People on the Claude Marketplace**

Zoho People is one of the listings on the Claude Marketplace, at claude.com/marketplace/plugins/zohopeople. The listing uses two names for what it offers: the Zoho People MCP Server and the Zoho People MCP connector. Both refer to the component that links an AI assistant, such as Claude, to employee and HR (human resources) data. In the listing's own words, "Zoho People MCP Server lets AI assistants access and manage employee and HR data using natural language." Natural language here means ordinary wording, the kind a person uses when typing a request to an assistant.

The listing describes the connector's reach by naming five areas that it can manage. These are employee records, attendance, leave, timesheets and HR-related information. The first four are specific kinds of data, while the last is a general category that the listing does not break down further.

Changing data comes with a condition. According to the listing, the connector can create, update and manage employee and HR records, and it can do so "with the required permissions." The ability to add a new record or alter an existing one therefore depends on those permissions being in place. The listing states the condition without naming the individual permissions involved.